**Someone had already picked a reply mode in Slack, and I can read it back through the Claude Tag API. So why did my update still log `is_virtual`? Seems like a bug.**

That is expected behavior. In the Activity Feed's `ccr_agent_updated` event, `is_virtual` in `updated_fields` means nobody had stored a setting or attached a Bundle on that channel or workspace before your API request. Two things are excluded from what counts as a stored setting:

* A reply mode that a person chose in Slack, even if a read returns it.
* The starting model of a code channel, meaning a channel started from another channel.

A channel with only those values can therefore still show `is_virtual`. This applies to the beta Claude Tag API, which only Claude Enterprise organizations can use.